Grant hunting at a small theater nonprofit has two stages. First someone discovers which foundations fund the arts; then someone reads each foundation's guidelines page. A volunteer developer is automating both stages and is unsure whether one web ability is enough.

The prebuilt toolset of Claude Managed Agents, `agent_toolset_20260401`, has a separate tool for each stage. `web_search` searches the web for information and is the tool for finding pages. `web_fetch` fetches content from a URL and is the tool for reading one. This job needs both:

```json
{
  "type": "agent_toolset_20260401",
  "configs": [
    { "name": "web_search", "enabled": true },
    { "name": "web_fetch", "enabled": true }
  ]
}
```

If the theater's staff supplied every link themselves, `web_fetch` alone would do and `web_search` would be set to `enabled: false`. The recommended default is both off, with each turned on only when the job calls for it.